Documents, images, exports and generated assets in a Claude chat can be turned into a shareable download link without leaving the conversation. Once a WeTransfer account is connected, the user only has to ask; the upload to WeTransfer and the returned link are handled by the WeTransfer connector listed in the Claude marketplace.